`chatway-connect-channels` is a skill included in the Claude marketplace plugin Shopify Customer Support by Chatway. It connects four channels to a Chatway inbox: WhatsApp Business, Facebook Messenger, Instagram and email. As part of that job, the skill checks which of the channels are already connected and explains what each channel requires.